**Seeing and adding a federation rule's workspaces in Go**

The workspaces of an organization's federation rule sit under /v1/organizations/federation_rules/{federation_rule_id}/workspaces. Reading them is a GET that yields `*pagination.PageCursor[anthropic.FederationRuleWorkspace]`, and the Anthropic Go SDK method is `client.Organization.Federation.Rules.Workspaces.List`. Adding a workspace is a POST to the same path that yields `*anthropic.FederationRuleWorkspace`, done with `client.Organization.Federation.Rules.Workspaces.Add`. The federation rule ID is the string argument for both calls.

```go
// query is an anthropic.OrganizationFederationRuleWorkspaceListParams
page, err := client.Organization.Federation.Rules.Workspaces.List(ctx, federationRuleID, query)

// body is an anthropic.OrganizationFederationRuleWorkspaceAddParams
added, err := client.Organization.Federation.Rules.Workspaces.Add(ctx, federationRuleID, body)
```